**`window.zoomCampaignSdkConfig` on iOS**

`window.zoomCampaignSdkConfig` is what a Zoom Virtual Agent iOS integration injects into its web view, according to the `virtual-agent/ios` skill in the partner-built Zoom plugin for Claude. The injection is done with `WKUserScript`, and the web view is a `WKWebView` that loads the campaign URL. The skill's integration model opens with these two steps:

```
- Load campaign URL in `WKWebView`.
- Inject `window.zoomCampaignSdkConfig` using `WKUserScript`.
```

The plugin is published in Anthropic's knowledge-work-plugins repository on GitHub.